Reciting facts and holdings comes easily to Ingrid, but she stumbles once her evidence professor moves past them. The cold-call-prep skill in the Law Student plugin (anthropics/claude-for-legal) predicts three harder categories of in-class question.

Reasoning questions ask why the court decided as it did, which arguments it rejected, and whether there was a dissent and what it argued. Application questions, or hypos, ask whether the outcome stays the same if a fact is different, how the case compares to a prior case in the syllabus, and "What's the limiting principle? Where does this rule stop?" Policy/theory questions ask what policy the court is protecting, whether the rule makes sense and what alternative approaches exist. The skill expects these categories usually to come after Facts and Holding.